Suppose a team building a ticket summarizer on the Claude API shortens its prompt and picks a faster model on day one. The team might never learn how good the summaries could have been. Anthropic's recommended order avoids this problem. Engineer a prompt that performs well while the model choice and the prompt are still unconstrained, and leave speed work until that prompt exists. The speed work that waits is called latency reduction, meaning strategies that shorten the time the model takes to process a prompt and respond.